What's material, what changed since the last brief, and what needs a decision: these are the three things a deal lead actually reads, rather than a list of 200 diligence findings. That premise is the stated reason Anthropic's claude-for-legal repository includes a skill for compressing diligence output to the right level for each reader. The skill is called deal-team-summary, and it is one of the skills in the corporate-legal plugin.